**Our chat UI should show a little "working on…" line while Claude Opus 5.6 reasons. I assumed streaming the summary would give me that live. Wrong?**

For that model, yes, the timing won't work. The Claude Messages API can deliver the thinking summary (the readable text you get with `"display": "summarized"` in the `thinking` field) in a stream. On Claude Opus 5.6 and Claude Sonnet 5.6, however, the summary arrives only once the reasoning has ended, so it can't narrate the wait as it happens.

The feature that fits your UI is thinking titles, which give you a short status line to show while Claude thinks. The streamed summary is still useful for showing users the reasoning after it finishes.